**The `tool_result` block for a successful call**

A `tool_result` block reports a tool's output back to Claude in the Claude API. For a call that succeeded, it includes four keys. `type` is `"tool_result"`, `tool_use_id` is the ID of the tool use block being answered, `content` is the output serialized with Python's `json.dumps`, and `is_error` is `False`. Below, `tool_request` is Claude's tool use block and `tool_output` is the tool's return value.

```python
tool_result_block = {
    "type": "tool_result",
    "tool_use_id": tool_request.id,
    "content": json.dumps(tool_output),
    "is_error": False
}
```